# Code review: new session actions against an old version pin

The project pins the Claude Agent SDK for TypeScript at 0.2.70. The pull request adds these options and calls:

```ts
const options = {
  sessionId: conversationUuid,
  toolConfig: { askUserQuestion: { previewFormat: 'html' } },
};

renameSession(conversationUuid, 'Landing page draft');
tagSession(conversationUuid, 'marketing');
forkSession(conversationUuid);
```

**On `sessionId`: fine at this pin.** The option came in 0.2.33 and specifies a custom UUID instead of an auto-generated one. Please confirm that `conversationUuid` really is a UUID and not one of our slugs.

**On `previewFormat`: also fine.** Version 0.2.69 added it, with `'markdown'` and `'html'` as the formats for the `preview` field on AskUserQuestion tool options. That release exposed `preview` and the `annotations` output in the public types, so the hand-written type for them can go.

**On the three calls: blocking.** All of them are newer than 0.2.70. `renameSession(sessionId, title, opts?)` arrived in 0.2.74, `tagSession(sessionId, tag, opts?)` in 0.2.75, and `forkSession(sessionId, opts?)`, which branches a conversation from a point, in 0.2.76. Raise the pin to at least 0.2.76. The bump also brings the `tag` and `createdAt` fields that 0.2.75 added to `SDKSessionInfo`, so the tag can be read back.

**A suggestion for our custom tools.** The `tool()` helper accepted optional `annotations` from 0.2.27 on, for the MCP tool hints readOnlyHint, destructiveHint, openWorldHint and idempotentHint. Our lookup tool is a candidate for readOnlyHint. These hints are a separate thing from the `annotations` output of AskUserQuestion, despite the shared name.